**Q: I previewed my local dev server in a Code session of Claude Desktop on 3P, and the external fonts and scripts don't load. The built-in browser is off. What's blocking them?**

Claude Desktop itself is. Where Code sessions run on the device, Claude Desktop on third-party (3P) applies the egress allowlist, `allowedEgressHosts`, to previewed pages, and since version 6.6395.0 it does so even with the built-in browser off. A request for a script, font, image, frame, or data is blocked when its host is neither `localhost` nor on the list.

An unset list, or one containing `*`, limits nothing in the preview pane. Administrators should also know that some connections opened by a page's scripts aren't checked, so the limit should be enforced at the firewall or proxy.